**I detached the access bundle from one Slack channel, so Claude Tag has no tools in there now, right?**

Not necessarily. An access bundle is a named set of connections, repository grants, domains, plugins, and instructions, and Claude Tag's three scopes stack downward: the Slack page (the organization-wide root), then the workspace, then the channel. A channel sees the union of everything above it plus its own bundle. Narrower scopes only ever add. Detaching the channel's bundle therefore removes just what that channel had added. Any bundles attached to the workspace or to the Slack page still apply in that channel, so Claude Tag keeps whatever those provide.